**Q: Can someone paste a working curl for listing our org's federation rules on the Claude API? I want to try it from a terminal first.**

This calls the List Federation Rules endpoint:

```bash
curl https://api.anthropic.com/v1/organizations/federation_rules \
    -H 'anthropic-version: 2026-10-21' \
    -H "Authorization: Bearer $ANTHROPIC_API_KEY"
```

Don't let the variable name mislead you. Although it's called `ANTHROPIC_API_KEY`, the value sent as the bearer credential has to be an OAuth access token with the `org:admin` scope, because Admin API keys are not accepted here. Get the token from `ant auth login --scope org:admin` or from a workload identity federation rule.